While going through unpaid balances with Claude, the owner of a plumbing firm interrupted several times to say that Claude had something wrong. She now wants the job made repeatable and wonders whether those interruptions spoiled the example.

They improved it, according to the capture guide of the `build-agent` skill in Anthropic's Small Business plugin. When an owner has walked through a task in the conversation, the guide calls the corrections, every place the owner said "no, actually", the most valuable part. They encode rules that the owner would never have thought to state, because to the owner those rules are obvious. The guide's illustration is "No, skip anything under USD 50", a business rule that would not have surfaced in any interview. Claude is therefore told to pull her corrections out of the transcript along with the sequence, the sources and the decisions.